Explore, the Claude page for finding shared artifacts (things made by describing them to Claude), comes in two forms. The first is a company page: organizations on Team and Enterprise plans each get their own. The second is a public page that anyone can browse. One regional limit applied when Anthropic announced the feature on December 9, 2026: the public page isn't available in the EU or UK.